What does an admin decide when generating a key to manage a Claude Console organization? Only what to call it and when it expires; there are no scopes to pick. Both choices come after clicking **Create admin key** on the Admin keys page (`platform.claude.com/keys/admin-keys`), and **Add** finishes the job. The result, a Console Admin API key, manages the organization where it was made. Limit who can create and hold one, since keys created while the Safety Cases API is available include Safety Cases access.